# Postmortem: a terminal demo of a Managed Agents session

**Summary.** A developer rehearsed a shell script that uses the Anthropic CLI (`ant`) to message a Managed Agents session and print the reply. Three runs went wrong before the script behaved as expected.

**Run 1: the start of the output was missing.** The script sent its message and opened the stream afterwards. `ant beta:sessions:events stream` delivers nothing that was emitted before it opened, so the early events never reached the script. The fix was stream-before-send: open the stream, then send the kickoff.

**Run 2: events were still missed.** The order was now right, but the send followed instantly. Because `ant` stays silent when the stream connects, the script could not tell that the connection was not ready. Adding a one-second wait addressed it:

```sh
# the stream has been opened above
sleep 1
ant beta:sessions:events send --session-id "$SID" > /dev/null <<'YAML'
events:
  - type: user.message
    content:
      - type: text
        text: Summarize the repo README
YAML
```

The send command reads this YAML from stdin. Its `events:` list holds a `user.message` entry whose `content` list contains a text block.

**Run 3: the script exited with the task unfinished.** The reading loop leaves at `session.status_terminated` or at the first `session.status_idle`. This idle carried `stop_reason.type: requires_action`, because a tool call was paused for approval. The loop had worked as written, since it does not distinguish a waiting idle from any other. The developer attached a terminal and approved the call:

```sh
ant beta:sessions connect "$SID"
```

**Requirements.** The loop runs on `ant` 2.14.1 or later and needs `jq`.